`strictKnownMarketplaces` in Claude Code's managed settings is a policy gate. It decides which plugin marketplace sources users may add, but it registers nothing, so listing a source doesn't put that marketplace on anyone's machine. To restrict marketplaces and pre-register them in a single file, combine it with `extraKnownMarketplaces`. The key also has an alias, `allowedMarketplaces`, which is another way to write the same setting.